Uploading a Cloudinary asset, renaming it, updating it, getting its details and deleting it each have a matching tool name: `upload-asset`, `asset-rename`, `asset-update`, `get-asset-details` and `delete-asset`. A sixth tool, `delete-derived-assets`, is named for deleting derived assets and is separate from `delete-asset`. These six are among the 23 tools that the Claude marketplace lists for the Cloudinary Asset Management MCP Server.